The technology lead at a regional lender has been asked how long it might take to get an AI helper for month-end mismatches from idea to working tool, and which model a large firm picked for the job. Morgan Stanley's case gives her one reference point. According to Anthropic's December 18, 2026 article, Morgan Stanley worked with Anthropic to develop an AI agent in under five months, using Claude Sonnet 4.6. The agent helps the firm's controllers, the finance staff who trace information across multiple systems when the books close each month, investigate breaks. A break is a difference between financial records that don't match. The timeline describes Morgan Stanley's own project, and the agent was in production as of the article's date.